**Controlling terminal Claude Code from a central place**

An administrator who wants to choose the model provider, restrict tools, limit MCP servers, offer plugins, or route telemetry for developers running Claude Code in a terminal can do much of this in the Enterprise Admin Console. The relevant fields live at **Organization settings > Desktop 3P**. Provider and model choices are on **Connection**, tool and mode limits on **Capabilities**, MCP servers on **Connectors**, marketplaces on **Plugins**, reporting on **Telemetry & updates**, and end-user attribution on **Appearance**. Claude Code honors many of these fields, though not all of them.